The same pairing, a key you control plus zero data retention, is allowed in one product and blocked in a specific setup of another. An organization on Claude Enterprise may use Claude Code ZDR (zero data retention) together with its key. A Claude Platform workspace under legacy zero data retention, known as Legacy ZDR, may not carry one, although a workspace on the beta Enterprise Frontier Safeguards (EFS) can. The key feature in each case is CMEK, customer-managed encryption keys.